Data classes are not used in the Anthropic Java SDK, the Java library for the Claude API. The reason is compatibility: adding a new field to a data class is not a backwards compatible change. Building the SDK on data classes would introduce a breaking change each time a class gained a field, and the SDK is designed to avoid that.